Code that reads the reply from the Claude Compliance API's `GET /v1/compliance/apps/sessions/local` can expect status 200 when the call succeeds. The body is a JSON object, not a bare list, so the sessions sit one level down. Each element there is a local session object whose `type` is `"compliance_local_session"`, and a page contains up to `limit` of them (100 by default, 500 at most). The array that a client iterates over to reach these session objects is the response's `data` field.